**Q: Anthropic Interviewer responses are only product feedback, right?**

Not only. Responses to Anthropic Interviewer do help Anthropic understand what its users want and need, but they also serve a broader research purpose. Anthropic uses them to gather data for the analysis of AI's societal and economic impacts.

For context, Anthropic Interviewer is a research survey tool that uses Claude to conduct detailed user research interviews automatically and at scale. It runs on Claude Free, Pro and Max, and it is not currently offered for commercial products such as Claude for Work and the Anthropic API.